A regulated function needs no special machinery in Claude Enterprise. Pluto, Claude Academy's example company, gives Payments & Trust its own group and the products its neighbors have, while delaying Claude Code until visibility reporting exists and keeping connectors read-only. Customizations are approve-first. The group's cap is sized normally, though each increase request gets a look before approval. Retention uses the shorter window, and the Compliance API is on. Where the whole organization is regulated, these answers become the baseline. Read as a set, they form one posture, not five separate exceptions.